`temporal-developer` is the application-building skill in the Temporal plugin for Claude. Its description says that it develops, debugs and manages Temporal applications across seven languages and platforms: Python, TypeScript, Go, Java, .NET, Ruby and Rust. The skill is intended for use when the user is building workflows, activities or workers with a Temporal SDK (software development kit).